Anthropic's Sales plugin, from the anthropics/knowledge-work-plugins repository, works with the tools a team already uses: its CRM, email, calendar, chat and call recorder. Connecting them is optional. When nothing is connected, the user can upload a file such as a pipeline export, a transcript or a list of accounts, and the skill works from that file.